**Planning exercise: three workloads, one pre-warm question**

A team runs three workloads on the Claude API and asks which ones should get a pre-warm, a `max_tokens: 0` request that writes the prompt cache before real traffic starts.

**Workload A: overnight summaries through Message Batches.** An engineer proposes adding a zero-token item to the batch. The API rejects `max_tokens: 0` inside a Message Batches request with an `invalid_request_error`, so the proposal cannot work. The job also runs in the background, and pre-warming pays off only when first-request latency is visible to a user.

**Workload B: an analyst chat tool with extended thinking.** Its requests set `thinking.type: "enabled"`, which is accepted only on Claude Mythos Preview and on Claude 4.6 and earlier models. The pre-warm cannot mirror this traffic, because that setting combined with `max_tokens: 0` is also an `invalid_request_error`. A pre-warm without it might still be useful, depending on where the model renders the thinking configuration in the prompt. Since that position is not stated per model, the team runs a trial: pre-warm, send the first real request, and inspect `cache_read_input_tokens` to learn whether the warmed entry was hit.

**Workload C: an interactive kiosk on `claude-opus-5-6` with adaptive thinking.** It has a large shared system prompt and sits idle for up to 40 minutes between visitors. A pre-warm suits it, but a single call at startup is insufficient, because pre-warmed entries are still subject to the cache TTL (time to live). Two options cover the gaps: re-warm the default cache at least every 5 minutes, or use `ttl: "1h"` and re-warm less often. Each warm call repeats the kiosk's real `thinking` and `effort` values.